# Decision guide: resolving a mismatch at a Claude for Manufacturing handoff

Skills in the Claude for Manufacturing plugin (GitHub repository anthropics/claude-plugins-official) exchange data through handoff contracts, which are files under `shared/contracts/` that define the shape a producer emits and a consumer reads. The contract rules settle several common questions.

**The consumer cannot read the producer's output. Should a converter be added?** It should not. The first rule forbids any transformation step between the two, so the producer's output must be exactly the consumer's input. The need for a translation layer shows that one skill has the wrong shape, and that skill is the one to correct.

**A field is missing. What does the consumer do?** The answer depends on the behavior that the contract declares for that field. Only three exist.

| Declared behavior | Consumer's response |
|---|---|
| Required | It blocks, reports the missing field and identifies the skill that should supply it. |
| Degrades | It continues and describes the limit in its output, in words. |
| Optional | It says nothing, because the field is genuinely additive. |

**Could the consumer fill the gap with a plausible value?** Neither "guess" nor "default silently" is a permitted behavior. The file `absent-is-not-zero.md` adds that absence is never interpreted as a zero, an empty list or a clean result.

**Two systems both report a "work order". Can one field hold both?** A production work order and a maintenance work order are different records that happen to share a term. Contracts give each its own field and its own name.